Seven Opus models, four Sonnet, four Mythos, three Fable and one Haiku can call a developer's tools from a script. The Opus IDs are claude-opus-4-5-20251101, claude-opus-4-6, claude-opus-4-7, claude-opus-4-8, claude-opus-5, claude-opus-5-5 and claude-opus-5-6. Sonnet covers claude-sonnet-4-6, claude-sonnet-5, claude-sonnet-5-5 and claude-sonnet-5-6. Mythos covers claude-mythos-preview, claude-mythos-5, claude-mythos-5-1 and claude-mythos-5-2. The remaining IDs are claude-fable-5, claude-fable-5-1, claude-fable-5-2 and claude-haiku-5-5. Together they form the model list for programmatic tool calling on Claude Platform.